Dana's company has `global.` inference profiles enabled in its Amazon Bedrock account, yet her AWS region is a `us-*` one, so Claude Code keeps choosing `us.` model IDs. She has been pasting full IDs by hand to get around it.

One environment variable covers this on the Invoke API. Setting `ANTHROPIC_BEDROCK_REGION_PREFIX` to `global` makes Claude Code try `global.` first, in place of the geography-specific prefix derived from the region.

Bash or Zsh:

```bash
export ANTHROPIC_BEDROCK_REGION_PREFIX=global
```

PowerShell:

```powershell
$env:ANTHROPIC_BEDROCK_REGION_PREFIX = "global"
```

In a `us-*` region, the primary model then resolves to `global.anthropic.claude-opus-5-6` where it previously resolved to `us.anthropic.claude-opus-5-6`. The setting is a preference and not a guarantee, and Claude Code ignores it in AWS GovCloud regions.